Amara develops a neighborhood-guide app on the Claude API. People ask it things like "is there a farmers' market this weekend?", and the results often describe towns far from where they live. She has been pasting a city name onto the end of every question.

The web search tool provides a dedicated field for this. In the beta Messages endpoint (`POST /v1/messages`), the version `web_search_20250305` accepts an optional `user_location` object, of type `BetaUserLocation`, which may also be null. It holds parameters for the user's location and is used to provide more relevant search results.

Amara adds `user_location` to the tool definition, beside `"type": "web_search_20250305"` and `"name": "web_search"`, and fills it with the location of the person asking. Because the field is optional, she can omit it for questions where place does not matter.